A biostatistician wants a histogram of every simulated trial outcome, but the approved model saved only summaries. His first thought is to add a few lines to the model script so it stores more.

The Clinical Trial Forecast skill, in the anthropics/life-sciences repository, rules that out at the write-up step. Its sim_finalize prompt treats the accepted `simulate.py` and `params.json` as frozen and tells Claude not to edit either file, because the job is to describe the accepted model without changing it. When extra per-simulation records are needed, Claude is to write a separate script, `finalize.py`, that imports or re-runs the model. That script must use the same seed and the same number of simulations, `n_sims`, as the accepted run. The extra arrays then come from `finalize.py`, while the two frozen files stay exactly as accepted.